# How to pull Claude Design and Claude Science usage per user

An administrator who wants to see who uses Claude Design or Claude Science can read both from the Claude API's List User Activity endpoint, part of the beta organization analytics group.

**1. Check access.** The organization must be on a Claude Enterprise plan, and the API key must have the `read:analytics` scope.

**2. Make the call.** The key goes in the `Authorization` header as a Bearer token:

```bash
curl https://api.anthropic.com/v1/organizations/analytics/users \
    -H 'anthropic-version: 2026-10-21' \
    -H "Authorization: Bearer $ANTHROPIC_API_KEY"
```

**3. Read the envelope.** The response is an object with two top-level fields. `data` is the array of user activity rows, sorted by email address. `next_page` is an opaque cursor for the following page, and it is null once no results remain. Because the cursor is opaque, a script should not try to parse it. A report is complete only after a response arrives with `next_page` set to null.

**4. Pick out the two product objects.** Each row holds them in this shape:

```json
{
  "design_metrics": {
    "distinct_projects_created_count": 0,
    "distinct_projects_used_count": 0,
    "distinct_session_count": 0,
    "message_count": 0
  },
  "science_metrics": {
    "delegation_count": 0,
    "distinct_session_count": 0,
    "message_count": 0,
    "remote_compute_job_count": 0,
    "skills_used_count": 0
  }
}
```

`design_metrics` covers Claude Design and has four counters, two of which concern projects. `science_metrics` covers Claude Science and has five, including delegations, remote compute jobs and skills used. The two objects share `distinct_session_count` and `message_count`, so those are the columns that a side-by-side table of both products can have in common.